**Q: If a caller hands my MCP server a valid basket ID, can I assume they're allowed to use that basket?**

That depends on whether the server authenticates callers. The non-normative design guidance in Model Context Protocol (MCP) specification 2026-07-28 calls such an ID a state handle, a string returned by one tool and passed into later calls, and it separates two cases.

On an authenticated server, the handle is a name, not a capability. Knowing the ID grants nothing by itself, so the server should validate the caller's authorization against the handle on every call.

On an unauthenticated server, the handle is necessarily a bearer token: presenting it is what gives access. There the server should generate handles with sufficient entropy, for example a UUIDv4, and give each one a bounded lifetime.